On Windows, this command uninstalls the now-closed Claude Science desktop app:

```
claude-science uninstall
```

It removes the program and the sandbox state, and it keeps both the data directory, where the member's work is stored, and `%LOCALAPPDATA%\ClaudeScience`, which holds launch logs and state. Uninstalling from Windows **Settings** or with the uninstall entry's `QuietUninstallString` has the same result.